**Design note: one shared MCP agent, many sessions**

*Goal.* Several engineers should use the same Claude Managed Agents agent to work with GitHub issues, each under their own credentials.

*Approach.* The MCP connector links the agent to a Model Context Protocol server, giving it outside tools and data over a standard protocol. The agent definition holds only the server's name and URL. Each session then passes `vault_ids`, referencing a vault of credentials registered in advance, so no secret lives in the shared definition.

*Platform.* Managed Agents is a beta feature with the header `managed-agents-2026-04-01`, offered on the Claude API, Claude Platform on AWS, Amazon Bedrock, and Claude Models on Google Cloud (Anthropic managed). This design targets the Claude API. A move to Amazon Bedrock would need rework, because servers are reached through AgentCore Gateways instead of URLs and the default permission policy is not the same.

*Infrastructure.* The agent is an `anthropic_beta_agent` Terraform resource, with the toolset nested in `tools`:

```hcl
tools = [
  {
    mcp_toolset = {
      mcp_server_name = "github"
      default_config  = { enabled = false }
      configs = [
        { name = "list_issues", enabled = true },
        { name = "add_issue_comment", enabled = true },
      ]
    }
  },
]
```

All of a server's tools are on by default, so `default_config` disables them and `configs` restores two.

*Transcripts.* Sessions keep state, and a transcript remains until someone deletes it. Zero data retention (ZDR) is unavailable for Managed Agents unless it is self-hosted under Legacy ZDR.